**Q: Some of my eval rows carry different grade keys than others. With no `metrics` in `_state.json`, which ones does hillclimb pick?**

All of them. When `_state.json` omits `metrics`, hillclimb's built-in `adapter.load()` infers them from the union of the `grade` keys. If one row is graded on `accuracy` and another on `accuracy` and `tone`, both end up as metrics.

Declaring `metrics` in `_state.json` is therefore optional with the built-in adapter. The `state.json` it produces still has the required `metrics` array, filled by inference. If you want to define the metrics yourself, write them in `.claude/hillclimb/<flow>/_state.json`, and the adapter passes them through.